# Memo to a budget owner: forecasting spend after the 5.2 upgrades

**Subject:** one workload moving to Claude Mythos 5.2, and one coding agent moving to Claude Fable 5.2

**Unit prices on the Mythos workload fall.** A million input tokens cost $8 USD on Claude Mythos 5.2, down from $10 USD on Claude Mythos 5.1. A million output tokens cost $40 USD, down from $50 USD. Prompt cache reads are priced per model: $0.20 USD per million tokens on Claude Mythos 5.2 and $0.25 USD on Claude Mythos 5.1. Don't copy either cache figure onto other models in the spreadsheet.

Holding an example month's token volumes fixed gives this comparison:

| Line item | Tokens | Claude Mythos 5.1 | Claude Mythos 5.2 |
|---|---|---|---|
| Input | 30 million | $300 | $240 |
| Output | 6 million | $300 | $240 |
| Cache reads | 200 million | $50 | $40 |
| Total | | $650 | $520 |

The table assumes that volumes stay the same, which only measurement can confirm.

**The coding agent carries an extra unknown.** At higher effort levels, such as `xhigh` and `max`, Anthropic observed Claude Fable 5.2 starting subagents to review its own work in an agentic coding product. On the same tasks, Claude Fable 5.1 started no such subagents. Subagents can make up a large part of a session's cost, so history from Claude Fable 5.1 may understate what a high-effort session uses.

**What engineering owes before the forecast is final.** For Claude Fable 5.2, the team will repeat the effort sweep (a comparison of effort levels) on its own evals and set new cost and latency baselines. It will also review the system prompts, skills and other instructions that were written for earlier models before reusing them.